**Decision Guide: Which Claude Cowork Feature Fits the Need?**

Claude Cowork lets a person hand multi-step work to Claude. Several features shape or extend it, and each answers a different need.

| The need | What to use |
|---|---|
| The same work has to run again and again | Scheduled tasks |
| Claude should have background that persists | Global instructions and projects |
| A recurring process has its own steps and expected outputs | A skill |
| Skills should be packaged together | A plugin |
| The work happens in a browser-based tool | Claude in Chrome |
| The work happens in an Office document | Claude for Microsoft 365 |
| Teammates should have the same plugin | The organization's marketplace |

**Scheduled tasks or skills?** Both relate to repeated work. Scheduled tasks are how Cowork runs recurring work. A skill is something a person builds for a recurring process, which helps Claude know their vocabulary, their steps, and the outputs they expect.

**Build or install?** Plugins can be installed, and they can be customized. A person can also bundle their own skills into a plugin. Team plugins are shared through the organization's marketplace.

**Where does standing context go?** Standing context is background that Claude keeps beyond a single prompt. Cowork receives it through global instructions and through projects.

**Chrome or Microsoft 365?** Claude in Chrome lets Claude drive web apps, which brings browser-based tools within reach of Cowork. Claude for Microsoft 365 covers Office documents, with Claude add-ins for working inside Word, Excel, PowerPoint, and Outlook.